**`accept`, `decline` and `cancel` in MCP elicitation**

`accept`, `decline` and `cancel` are the three actions that an MCP elicitation response can carry, after a server has asked the user for input through a native form. With `accept`, the user submitted the form, and `content` is present and validated against the server's schema. With `decline`, the user explicitly said no. With `cancel`, the user dismissed the form by pressing escape or clicking away. No `content` comes with `decline` or `cancel`. Anthropic's `build-mcp-server` skill documents these states in its elicitation reference.